**Finance wants to know how much of our Claude bill comes from US-only inference. Is there an API for that?**

Use the Usage and Cost Analytics API, which can track usage and costs by inference geo. Inference geo is the Claude Platform data residency setting for where model inference runs, with `"us"` and `"global"` as its two values.

The breakdown is useful because the two geos are priced differently. On Claude 4.6 and later models, `inference_geo: "us"` costs 1.1x the standard rate for input tokens, output tokens, cache writes and cache reads, while `"global"` is billed at standard pricing. Tracking by inference geo shows how much usage and cost falls under each value.